**Picking a wait time when two headers disagree, or one is missing**

Retry logic for a rate-limited Claude Compliance API call may see two slightly different answers to "when can I send again?": a reset timestamp in `anthropic-ratelimit-requests-reset` and a wait in seconds that runs a little past it. The difference is a small safety margin that the seconds value might carry, and the seconds value is the one to obey. That header is `retry-after`. Should a 429 reach your client without it (an intermediary might have removed it), wait 1 second, then 2, then 4, doubling to a ceiling of 60 seconds.